A developer building a sales dashboard chatbot in Python has a remote server that can draw charts. Users should be able to type a request and get the picture back from one API call.

The MCP connector (beta) in the Messages API does this. It connects to a remote Model Context Protocol (MCP) server by URL. The call defines the server in `mcp_servers`, adds an `mcp_toolset` that names it in `tools`, and turns on images with the `mcp-client-2026-11-21` beta:

```python
client = anthropic.Anthropic()

response = client.beta.messages.create(
    model="claude-opus-5-6",
    max_tokens=4096,
    messages=[{"role": "user", "content": "Chart our revenue by quarter."}],
    mcp_servers=[
        {
            "type": "url",
            "url": "https://example-server.modelcontextprotocol.io/sse",
            "name": "example-mcp",
            "authorization_token": "YOUR_TOKEN",
        }
    ],
    tools=[{"type": "mcp_toolset", "mcp_server_name": "example-mcp"}],
    betas=["mcp-client-2026-11-21"],
)

print(response)
```

The URL and token are placeholders for the real charting server's values. The `mcp_server_name` repeats the server's `name`, and no other `mcp-client` header may be sent alongside this one.